**What does a Small Business plugin skill have to check before ranking products from QuickBooks data?**

Trap 5 of the QuickBooks report traps file in Anthropic's Small Business plugin tells skills to total any product breakdown first and compare it against income for the same period. When the breakdown covers materially less than the profit-and-loss report, the skill must say what share it covers before offering its first conclusion. The file gives this sample wording:

> *"Product-level detail covers USD 36,588 of the quarter's USD 971,794 — about 4%. These rankings describe the wholesale line only, not the business."*

Rankings and other conclusions follow only after that disclosure.